Estimating income tax for a U.S. state, comparing one jurisdiction with another, and inspecting dataset versions and coverage are three tasks that one Claude marketplace plugin handles. The estimate is conditional, since it is offered only when the inputs that it requires are substantiated. These abilities belong to AdvisorWorld Reference Data, whose listing describes its output as reference information, not as tax or legal advice.